**Q: Quick check before I write my audio handler: raw audio in the Zoom Linux Video SDK is mono, 16-bit, 32 kHz?**

Correct, going by the Zoom plugin's Linux Video SDK guide in Anthropic's knowledge-work-plugins repository. It describes raw audio as PCM 16-bit mono, meaning uncompressed audio samples, with these properties:

```
PCM 16-bit Mono (32kHz):
Sample Rate: 32000 Hz
Bit Depth: 16 bits per sample
Channels: 1 (mono)
Buffer: char* array of signed 16-bit integers
```

Note the last line when writing the handler. The buffer's type is `char*`, but its contents are signed 16-bit integers, one 16-bit value per sample, on a single channel at 32000 samples per second.